**Questions from a team lead running shared Code projects in Claude Desktop**

*Someone has left the team. Can I take them off a shared project?*
Yes, if you are the project's owner. Claude Desktop v1.22209.0 (2026-07-16) added Code controls that let owners remove members. The members dialog also gained a way to copy an invite link.

*How do I stop a project from starting more sessions for a while?*
Use Pause Project in settings. Added to Code in v1.24012.0 (2026-07-21), it paused both the project's coordinator and new session spawning. A Resume banner above the composer, the message entry box, marks the paused state.

*I queued several messages and one is wrong. Can I change only that one?*
Version v1.22209.0 gave every row in the queue three actions, named Edit in composer, Send now and Remove. Right-click is supported for them too.

*Our custom plugin marketplace changes often. Does it have to be refreshed by hand?*
Version v1.24012.0 introduced an option that keeps custom plugin marketplaces up to date automatically. It also repaired two faults. A refresh had been reporting success before its sync ran, and adding an existing marketplace a second time had left its contents unrefreshed.

*We are on a third-party (3P) deployment and code on SSH hosts. Does the allowed workspace folders policy reach those sessions?*
It has since v1.22209.0, which applied the policy to Code sessions on SSH hosts. The folders on the remote host are what the policy is checked against.